**Decision guide: what claude-tag-oncall does with a post in the monitoring channel**

The claude-tag-oncall plugin for Claude Tag (@Claude in Slack) separates two kinds of channel. The monitoring channel, also called the oncall channel, is a team's standing home for alerts and day-to-day rotation talk, and a workspace usually has one per team or rotation. The incident channel is short-lived, opened per incident or serving as a shared alerts feed, and gets no setup by hand.

Alerts monitoring, a part of the `incident-investigate` skill, runs in the monitoring channel as a standing sorting layer for channels where other systems post alerts. Its response depends on what arrives.

| What is posted | What the skill does |
|---|---|
| Real signal | Investigates in that alert's thread |
| Repeats, twins and storms | Folds them into one thread |
| Flapping or stale alerts | Flags them; Claude never clears them |
| Recovery notices and feed chatter | Stays silent |

**Is the alert rule itself bad?** The skill drafts a fix for a person, but only where team policy allows it.

**Did an alert go unanswered?** An optional morning review, run on a schedule, covers the alerts that nobody answered.

**Does an investigation need an incident channel?** It does not. `incident-investigate` runs mainly in incident channels, but it works in the monitoring channel too, in the thread of whatever raised the matter. The trigger there can be an alert landing, whether a bot posted it or a person typed it, or someone asking. In either channel the job is the same: triage, investigate, report findings that a human can check, and fix the problem where possible.